**Scope of the self-hosted files beta**

`self-hosted-files-2026-12-09` belongs only on requests to your own self-hosted Claude Managed Agents server. There, it's required for uploading, listing, reading, downloading, or using a file through the preview Files API. The hosted service refuses it. A client that talks to both destinations therefore includes the beta for the self-hosted server and leaves it out for the hosted service.